**Do I repeat the system prompt and tools on later requests?**

*I figured that I'd send tools and the system prompt on the first call only, then just messages afterwards. How does Anthropic's thinking-with-tools tutorial handle it?*

It sends them every time. All Claude API requests in the Python loop pass through one `send()` function, so `system`, `tools` and `thinking` stay identical while the `messages` list grows:

```python
SYSTEM = (
    "After each tool result, reflect on what it shows and "
    "plan your next step before you act."
)

def send() -> Message:
    response = client.messages.create(
        model="claude-opus-5-6",
        max_tokens=16000,
        thinking={"type": "adaptive", "display": "summarized"},
        system=SYSTEM,
        tools=[get_record],
        messages=messages,
    )
    return response
```

`get_record` is the lookup tool. The system prompt asks Claude to reflect on every tool result and plan the next step before acting.